**`request_counts` and `results_url` of a Message Batch**

`request_counts` is an object on a batch in the example response of the Claude API's List Message Batches endpoint (`GET /v1/messages/batches`, beta reference). It tallies requests under five keys: `processing`, `succeeded`, `errored`, `canceled` and `expired`. Next to it, `results_url` follows the pattern `https://api.anthropic.com/v1/messages/batches/{batch id}/results`.

```json
{
  "request_counts": {
    "canceled": 10,
    "errored": 30,
    "expired": 10,
    "processing": 100,
    "succeeded": 50
  },
  "results_url": "https://api.anthropic.com/v1/messages/batches/msgbatch_013Zva2CMHLNnXjNJJKqJ2EF/results"
}
```